**Q: Which errors should my reconnect loop retry? Python, Claude Managed Agents stream, async tools.**

Catch `anthropic.APIError` and re-raise it when `status_code` is 400, 401, 403 or 404. For any other API error, sleep one second and reopen the stream. Reconnect as well when the stream ends early with no error, which the server can do after several minutes without an event. Placing the sleep after the `try` block covers both cases.

```python
import time
import anthropic

def read_until_done() -> None:
    while True:
        try:
            with client.beta.sessions.events.stream(session.id) as stream:
                # read_turn is yours: replays history, reads the stream, True when the turn is over
                if read_turn(stream):
                    return
        except anthropic.APIError as error:
            if getattr(error, "status_code", None) in (400, 401, 403, 404):
                raise
        time.sleep(1)
```